The window of a fitness studio's Zoom class app stops responding while video plays, and its maintainer wants to know what to check.

Two entries in the production checklist of the Zoom plugin's Video SDK Windows guide apply. The first says to marshal all UI updates to the main thread, meaning that code which changes the interface is handed to the UI thread to run. The reviewed samples did this with `InvokeRequired` and `BeginInvoke` in WinForms, and with the Dispatcher's `CheckAccess()` and `BeginInvoke` in WPF. The second says to throttle video at 30fps to prevent the UI from locking. Both the WinForms and WPF samples applied that 30fps limit, and the review noted for WinForms that it prevents UI overload.